**Swapping our Rust client from AWS credentials to a Bedrock bearer token. Can I delete that `anthropic-version` header line while I'm in there? We run Claude Opus 4.6.**

Keep it. The `.default_header` call is required for models numbered 4.6 or lower, whichever way you authenticate. With Anthropic's Rust SDK, the token goes in through `.auth(...)`:

```rust
let client = bedrock::ClientBuilder::from_env()
    .auth(bedrock::Auth::ApiKey("your-bearer-token".into()))
    .region("us-west-2")
    .default_header("anthropic-version", "bedrock-2023-05-31")
    .build()?;

let params = MessageCreateParams::builder()
    .model("us.anthropic.claude-opus-4-6-v1")
    .max_tokens(1024)
    .messages([MessageParam::user("Hello!")])
    .build();
let message = client.messages().create(params).await?;
println!("{}", message.text());
```

Those models don't support API version `2026-10-21` on Amazon Bedrock, and requests that send it can return a 400 error. Import `bedrock` from `anthropic::platforms`, and import `MessageCreateParams` and `MessageParam` from `anthropic::types::messages`.